**Q: My app sorts thousands of incoming support emails into queues every hour, and a bigger agent farms out small jobs to helper models. Is Claude Haiku 5.5 a sensible pick for either of those?**

Both match what the model was built for. Claude Haiku 5.5 targets high-volume, latency-sensitive work, meaning many requests where a quick response matters. Classification, routing, extraction, and subagent tasks are the typical cases. Sorting emails into queues is classification and routing, and the helper jobs are subagent tasks.

Claude Haiku 5.5 also supports adaptive thinking, in which the model determines when and how much to think. You can pair it with the `effort` parameter on the Claude API to trade response quality against speed and cost.